**Interview questions for an engineer who will own an async-tools client**

These prompts cover Claude Managed Agents (beta, header `managed-agents-2026-04-01`) with async tools, where scripts started by the agent make tool calls that the client answers.

**1. Your process crashed. Why not resume from the last event ID you stored?**
A strong answer notes that an event can become readable later than one that follows it. The client lists the threads and reads each thread's events from the start. A candidate who suggests checking only the latest idle event has missed that a call can be waiting on the client while the thread is `running`.

**2. The history shows an unanswered `charge_invoice` call, and your own record says you started it. Now what?**
Don't start it again. Send the result once it is available. If the work was lost, send an error result saying the outcome is unknown. As a follow-up, ask about an unstarted custom tool call that was already allowed but shows `ask`: the client runs it and returns a custom tool result without confirming twice.

**3. Who decides how long a custom tool call may run, and what follows a timeout?**
The client sets the limit for each call its code answers. The error result reaches the script that made the call, while other scripts keep going. The agent might call the tool again, so a repeated call has to be safe.

**4. A script has to stop, with no exceptions. Which event?**
`user.interrupt`, which ends every open script of the threads it reaches and closes their open calls. A `user.message` asking the agent to end one script targets only part of the primary thread's work, but the agent might not do it.